**Measuring product-market fit without self-deception**

Product-market fit (PMF), as Anthropic's guide "The Founder's Playbook: Building an AI-Native Startup" describes it, shows up when a specific, identifiable group of users values a product enough to return to it, pay for it or tell others about it. Genuine evidence of PMF ends the minimum viable product (MVP) stage, regardless of whether the product feels complete.

The guide traces a common error to timing. Founders who mistake early traction for PMF are typically those who began tracking data after launch, and who picked metrics to assess what was working instead of metrics to surface what was not. Its remedy is a measurement framework established before the first user shows up. Claude helps define which metrics matter for the product, and the founder sets retention benchmarks, activation criteria, and Day 7 and Day 30 targets ahead of release.

A second step is to describe what a false positive would look like for this particular product. The Playbook offers three examples: people sign up but never activate, revenue arrives without retention, or initial enthusiasm fails to become repeat usage. After the numbers come in, the founder asks Claude for the adversarial case against the traction: "what would a skeptic say about these numbers?"

One survey serves as a litmus test. The Sean Ellis test puts a single question to active users: "How would you feel if you could no longer use this product?" A "very disappointed" share above 40% is, in the guide's view, a meaningful indicator of PMF.

An indicator still falls short of confirmation. The Playbook holds that PMF is a pattern that has to persist over multiple iteration cycles, so no one data point settles it. Advancing to the Launch stage remains a judgment call in which founder intuition and collected evidence both count.